**Why listing `sonnet` may not allow every Sonnet model in Claude Code**

An admin writes `["sonnet", "claude-sonnet-4-5"]` expecting all Sonnet models to be selectable, yet users see only the IDs matched by `claude-sonnet-4-5`. The cause is a rule of the `availableModels` allowlist: once the effective list holds a version prefix or full model ID from a family, the family-wide entry for it stops working. Here the second item switches off the `sonnet` wildcard, leaving the narrower entry to decide what Claude Code permits from that family.